**Briefing: what Caffeine claims about its infrastructure and app data**

*Subject.* Caffeine is an AI app builder available as a connector in the Claude marketplace. The statements below are Caffeine's own claims, made in its marketplace listing.

*Where apps run.* Caffeine places every app a user builds on the Internet Computer (ICP). The listing's description of ICP is "a sovereign, serverless cloud that stays under your control."

*Availability and attacks.* According to the listing, Caffeine apps differ from apps on a normal cloud account in that they can't be taken down or shut off. It adds that they are built to be immune to infrastructure hacks and to traditional cyber attacks.

*Upgrades.* Each upgrade to an app is checked, Caffeine says, so that a change can't silently lose the user's data. The listing sums up the outcome as tamperproof serverless software with safe upgrades and no vendor lock-in, in which the software and data stay the user's own.

*Use of the data.* Caffeine also argues that its apps are more than tools. In its words, an app's data becomes "a living model of your business" that the owner can simply ask. A plain-language question such as "which project is most profitable?" gets an answer, and the owner does not have to build a dashboard to obtain it. On this account the software doubles as a source of insights.